Before optimizing an invoice-extraction service, a developer needs to know what one processed invoice costs on the Claude API. Her first instinct is to rerun a month of documents and see what gets charged.

The `/claude-api cost-optimize` workflow takes the honest number that is cheapest to obtain, trying options in order:

1. **History, which is free.** Compute cost per task from usage and cost reports, or from the application's own logged `usage` objects.
2. **A baseline run, which is paid.** Run the eval, or replay a representative sample of real requests when there is no eval. The expected cost is stated and her approval obtained first.
3. **An estimate.** If she declines the spend, the baseline is estimated from the code and any bill figure she can read off the Console, labeled as an estimate, and work continues.

If her service logs `usage`, no rerun is needed.